When a memory version needs redacting in Claude Managed Agents for Amazon Bedrock (beta), the client builds a URL from the store's ID, the `memory_versions` segment, the version's ID and a final `redact` segment, then calls it with the POST method:

```
POST /anthropic/v1/memory_stores/{memory_store_id}/memory_versions/{memory_version_id}/redact
```

The Amazon Bedrock Memory Stores API lists this endpoint under the name Redact a Memory Version.